**Decision guide: choosing the report page format in report-builder**

In Anthropic's Small Business plugin, the report-builder skill delivers a chat summary, an XLSX workbook, and then a report page that supplements both without replacing either. To pick the page's format, the skill tells Claude to read the `Output preference` in the owner's `## Business context` block, following the shared rule in `../../shared/artifact-style.md`. A markdown file is never the default.

**If the preference is the visual artifact (the default):** Claude renders an HTML page in the house style. The three findings open the page in their own panel. Each headline metric becomes a stat tile whose context line is its comparison. Rows grouped by location, product or rep form a table with right-aligned tabular-nums. A metric measured versus target carries a status pill: good when on target, warn when slipping, critical when missed. Data sources marked "n/a" share one quiet footer line.

**If the preference is docx or md:** the same content goes out as a DOCX or markdown file.

**If the preference is notion:** Claude creates a Notion page through the connector, at a named destination, and never overwrites.

**If the preference is canva:** Claude creates a Canva Doc through the Canva connector. Each run gets a new design named with the date, and tables become lists.

**If Notion or Canva is preferred but not connected:** Claude falls back to the visual artifact and says that the missing connection is the reason.

**If the preference is "Best for skill":** Claude uses the visual artifact, because a report is read on screen and compared week to week.

Under the docx, md, notion and canva preferences, the XLSX still ships alongside the page.